To learn which OAuth scopes a token receives when it is minted through a given federation rule, read a single space-separated string on that rule. The Anthropic Terraform provider, in public beta under the address `anthropics/anthropic`, reports it in the `items` list of its `anthropic_federation_rules` data source, where the attribute is named `oauth_scope`.